The "Quick Assessment" is Step 3 of the deal-screening skill in Anthropic's anthropics/financial-services repository. It opens with a verdict, which is one of Pass, Further Diligence or Hard Pass. A bull case follows, in 2-3 bullets on why this could be a good deal, and then a bear case, in 2-3 bullets on key risks and concerns. The assessment ends with key questions, meaning what would need to be answered on a first call.